**OpenLens: measuring a brand in AI-generated answers**

OpenLens is a product listed in the Claude plugin marketplace, at claude.com/marketplace/plugins/openlens. It measures how a brand appears in the answers that AI systems generate. The listing sums this up in a one-line tagline: "Track your brand's visibility across every major AI platform."

The platforms behind that tagline are named individually. Once OpenLens is connected to Claude, a user can check a brand's visibility across seven of them:

- ChatGPT
- Perplexity
- Google AI
- Gemini
- Grok
- Claude
- DeepSeek

Claude therefore has two roles. It is the assistant that OpenLens connects to, and it is also one of the platforms on which visibility is checked. Google AI and Gemini are counted as separate entries.

According to the marketplace listing, OpenLens supports three kinds of analysis beyond the basic visibility check. A user can compare the brand against competitors, can see which sources the AI engines cite, and can track how the brand's presence shifts over time. The first places the brand next to others, the second looks at citations, and the third follows change.

The intended users are marketing agencies and brands doing generative engine optimization, abbreviated GEO. An agency or a brand in that line of work is the audience for which OpenLens says it was built.